**Headers of List Vaults**

List Vaults (`GET /v1/vaults`), a beta endpoint of the Claude API, accepts three headers, each marked optional:

- `anthropic-version` takes a string.
- `anthropic-beta` takes an array of `AnthropicBeta` values.
- `anthropic-workspace-id` takes a string.

The curl call below sends the first two of them, along with a bearer token for authentication.

```bash
curl https://api.anthropic.com/v1/vaults \
    -H 'anthropic-version: 2026-10-21' \
    -H 'anthropic-beta: managed-agents-2026-04-01' \
    -H "Authorization: Bearer $ANTHROPIC_API_KEY"
```